"Multi-agent teams under latency pressure and budgets" is a Claude Cookbook recipe with working code for making agents time-aware. It applies two changes to a team of agents: telling them that time matters, and showing them the elapsed time on every request. The notebook is at https://github.com/anthropics/claude-cookbooks/blob/main/patterns/agents/latency_multi_agent.ipynb. The time-matters statement has two possible homes, the agent's first `user` message or the system prompt. Because these changes can lower scores, measure them on your own tasks before you keep them.